A documentation lead wants Claude to look through GitLab projects and report pipeline results, but she doesn't want it editing issues or posting comments yet. A colleague on the support team wants the opposite: Claude filing and updating issues from chat.

For the Claude Tag GitLab connector, the scope granted to the token when it's created in GitLab settles this. A scope is the permission level attached to the token, and there are two choices:

| Scope | Access |
| :- | :- |
| `read_api` | Read-only |
| `api` | Read and write |

The documentation lead's goal needs only `read_api`. Her colleague's needs `api`, since managing issues and commenting on merge requests are writes. The connector holds one token, so the admin picks the scope that fits how Claude will be used. Neither scope enables git pushes over HTTPS, because the connector is API-only.